**Missing sessions and open organization choice after a Claude Desktop policy change**

A user relaunches Claude Desktop and finds Claude Console as the sign-in, no way to move the app over to a claude.ai account, and earlier claude.ai sessions absent from the Code tab. The same user can pick whichever Console organization they like, even a personal one, and Claude Code's `forceLoginOrgUUID` setting doesn't prevent it; narrowing the options means keeping the device on its managed profile. All of this is the expected outcome of moving the app to a third-party (3P) deployment with Claude Console sign-in.